**Holding session startup until an HTTP or SSE MCP server connects**

By default, HTTP and SSE MCP servers connect in the background in Claude Code self-hosted sessions, a public beta on Team and Enterprise plans in which your own runner process executes cloud sessions. To have a session pause for up to 5 seconds before it first takes its tool list, you accept slower initialization and pick a scope. For one HTTP or SSE server, put `alwaysLoad: true` in its entry. For every server, set `MCP_CONNECTION_NONBLOCKING=0` in the runner's environment. When 5 seconds is the wrong length, the variable that adjusts it is `MCP_CONNECT_TIMEOUT_MS`.